# How to Pre-Approve Lint and Test Commands in Claude Code

This procedure lets Claude Code run a project's lint and test scripts without a permission prompt and stops it from reading `.env` files. It uses the user settings file, which applies to you in every project on the machine.

1. Open `~/.claude/settings.json` in your editor and add the following:

```json
{
  "$schema": "https://json.schemastore.org/claude-code-settings.json",
  "permissions": {
    "allow": [
      "Bash(npm run lint)",
      "Bash(npm run test *)"
    ],
    "deny": [
      "Read(./.env)",
      "Read(./.env.*)"
    ]
  }
}
```

2. Read through the `permissions` block. Every string in it is a rule naming a tool and what that tool may do. The two `Bash` rules allow the npm scripts, and the two `Read` rules deny access to the environment files.

3. Keep the `$schema` line. It points at the published JSON schema for Claude Code settings, which gives autocomplete and inline validation in VS Code, Cursor, and any other editor with JSON schema support. The schema can trail the newest CLI releases, so a warning on a recently documented key doesn't mean that your configuration is invalid.

4. Check the syntax before saving. Settings files are strict JSON, so a `//` comment or a trailing comma is a syntax error, and Claude Code reports such a file as a Settings Error at the next start.

5. Save the file. Claude Code watches its settings files and reloads them on change, and edits to `permissions` apply to a running session without a restart.

6. Run `/status` inside Claude Code to confirm that the file loaded.